**`claude-fable-5-2` in the Java SDK: which release?**

Version 3.7.0. The Anthropic Java SDK added two models in that release, dated 2026-11-09: `claude-fable-5-2` and `claude-mythos-5-2`. They arrived together, so a single upgrade to 3.7.0 or later covers both names.

If your project's SDK doesn't include them, look at the version number in your build. Version 3.6.0 (2026-11-05) and everything before it predate the addition of these two models. Upgrading to 3.7.0 also brings that release's other changes, including the `user_profile.program_status_updated` webhook event and parent organization filtering and grouping in the usage and cost reports.